# Pull request description: stop saving tag key settings between runs

**Scope.** This change affects our job that tags claude.ai projects through the Claude Admin API for project tags (beta, header `ce-project-tags-2026-10-09`).

**Problem.** The job saved `allow_any_value` for each tag key and reused it on later runs. An organization owner can switch that setting at any time, so the saved copy can be wrong.

**Changes.**

1. Every run now begins with `GET https://api.anthropic.com/v1/organizations/apps/project_tag_keys`.
2. A `404` error from that request ends the run before any write.
3. `allow_any_value` is no longer stored from one run to the next.
4. The job no longer assumes that a key set to **Any value** takes every value. After such a switch the key keeps its list, and values archived on the list remain refused. The API doesn't return that list, so the job can't screen for them in advance and reports refusals to a person instead.

**Out of scope, because the Admin API can't do it.** Creating tag keys or projects isn't possible through the API. An owner handles the following at https://claude.ai/admin-settings/tags:

- archiving or restoring a tag key, or a value on its list
- switching a key between **Predefined values only** and **Any value**
- allowing a key on chats and sessions, or requiring it on new ones
- making a key required on newly created projects

**Known gap.** A fresh listing doesn't reveal which tag keys are required on newly created projects, because the API doesn't say. Our Admin API key, which has the project tag scopes, is able to remove a required value, so the job's removal step still depends on asking an owner which keys to leave alone.